**How many cases does my `error_code` switch need for advisor failures?**

*I've seen two values in testing so far. I'd rather define the full enum now than discover the rest in production.*

Seven. When Claude's advisor tool (a beta Messages API tool that lets the executor model consult an advisor model) fails, the `advisor_tool_result_error` carries one of these:

- `max_uses_exceeded`: the turn hit the tool's `max_uses` cap.
- `too_many_requests`: the advisor was rate-limited.
- `overloaded`: the advisor hit capacity limits.
- `prompt_too_long`: the transcript exceeded the advisor's context window.
- `execution_time_exceeded`: the advisor timed out.
- `model_not_found`: the configured advisor model is not available.
- `unavailable`: any other advisor failure.

The last value is the catch-all. None of the seven fails the request itself; the executor proceeds without further advice.